The skill-creator skill in anthropics/claude-plugins-official drops two evaluation methods when Claude is building a skill on Claude.ai. Quantitative benchmarking is skipped because it relies on baseline comparisons, which aren't meaningful without subagents, and Claude.ai doesn't have subagents. Blind comparison, an A/B comparison between two outputs, is skipped too, as it requires subagents. In place of benchmarking, Claude is told to focus on qualitative feedback from the user.